**`screenshot` member: building its result in Python**

`screenshot` is a member tool of the Claude API's browser use tool (`browser_toolset_20260801`) whose result is an image rather than text. Your code captures the viewport and returns a content list with an image block. In this sketch, `png_base64` is the base64-encoded PNG of the capture:

```python
def capture_screenshot(png_base64):
    return [
        {
            "type": "image",
            "source": {
                "type": "base64",
                "media_type": "image/png",
                "data": png_base64,
            },
        }
    ]
```